Get Plugin Version (`GET /v1/organizations/plugins/{plugin_id}/versions/{version}`), part of the Plugins API for Claude Enterprise organizations, accepts two kinds of credentials. The first is an Admin API key that has either the `read:plugins` scope or the `read:org_audit` scope. The second is a Compliance Access Key that has the `read:compliance_org_data` scope. The second option has a condition: `read:compliance_org_data` is accepted only while the Compliance API is enabled.